**Could one helper function build the settings payload for both channel setup and later updates in Claude Tag, or do they behave differently?**

One helper works. The Claude Tag API (beta, Claude Enterprise organizations only) writes settings through a `settings` object, named `Settings` in C# and Go, and the same rules for changes apply to it in all three operations that take it. For instance, a setting that you leave out is unchanged in each.

What differs is whether the object must be present. Update Slack Channel and Update Slack Workspace require it, so your helper has to supply it for those calls. Set Up Slack Channel accepts it but doesn't require it, so a setup request can go out without one.